Claude API version `2026-10-21` launched on these platforms:

* the Claude API
* Claude Platform on AWS
* Claude Models on Google Cloud (Anthropic managed)
* Claude Models on Google Cloud (Google managed)
* Microsoft Foundry
* Amazon Bedrock, for Claude 4.7 and later models

Bedrock is the entry with a model condition attached, and earlier Claude models there remain on the API version already in use. Claude Platform on AWS is listed separately from Amazon Bedrock.